Pinning `anthropic-version` to one value does not freeze the Claude API completely. Within a single API version, Anthropic may make four kinds of change:

- add optional inputs
- add values to the output
- change the conditions under which specific error types occur
- add new variants to enum-like output values, such as streaming event types

Existing input and output parameters remain preserved for that version while these changes happen.